**Anthropic's IPv6 address range**

Anthropic's IPv6 address range is `2607:6bc0::/48`, according to the evaluation answers in the Claude Cookbook retrieval augmented generation (RAG) guide published July 2, 2024. In the recorded Basic RAG run, the generated answer and the reference answer both gave this range, and the judge model, Claude 3.5 Sonnet, marked the response as correct.